On an airgapped host, scanned contracts can fail to extract with no obvious cause unless `eng.traineddata` has been pre-staged and `TESSDATA_PREFIX` has been set. The reason is that this tesseract language file (~15 MB) is normally downloaded during the first OCR run and then cached, at `~/Library/Application Support/tesseract-rs/tessdata/` on macOS. Extraction of text layers through `lit parse --no-ocr`, a liteparse command, works without any network access. This warning applies to Contract Reasoning, the contracts skill in Anthropic's Claude for Healthcare plugin.